When a lawyer has finished a demand intake and wants a letter ready to send, or says "draft the demand" or "write the [type] letter", the litigation-legal plugin in anthropics/claude-for-legal has a skill for the job. Before any drafting, it works through privilege, waiver, admission and FRE 408, the settlement-communication rule in federal forums. The user ends up with a .docx draft and a post-send checklist, and is offered the chance to create a matter. That skill is demand-draft, run with the command `/demand-draft`.